T-Mobile once used Claude to map one of its most complex systems over a single weekend, according to Anthropic's December 17, 2026 article about the company. In that same case, T-Mobile also had Claude propose fixes for problems that customers had recently experienced. The article gave this as an example of T-Mobile's practice of asking Claude to map how a system works and what it connects to.